Meaningful experience with Claude Code or Claude Cowork, together with a track record of community involvement, is what Anthropic says an applicant should bring in order to lead a local Claude community with its support. Holding a developer title is not a condition. These criteria apply to the Claude Community Ambassadors program, where Anthropic states "No developer title required."